**Worked example: a fold that disturbs a neighbour**

This hypothetical follows the fold step of Anthropic's single-agent-loop-kit. A team has two subagents that start from the same lookup tool. It folds the first one, so that subagent's knowledge becomes a skill and the lookup becomes a tool the main agent calls directly. The second subagent stays in place.

The eval runs as the next variant. A `change.md` file goes into the variant directory, opening with a line on what changed, and the variant is compared with the last one kept:

```bash
python3 <skill folder>/scripts/compare.py .claude/hillclimb/<flow> <last kept variant> <this variant>
```

Suppose a few tasks in the second subagent's domain score worse. The kit names four usual causes for a close or slightly worse result: a skill description that fails to trigger, a dropped rule, a tool returning too little, or the main agent answering a neighbour's question with a newly gained tool. Here the traces show the fourth. The main agent called the lookup, answered from less than the second subagent would have gathered, and did not delegate. The kit's own example run had this problem, where it appeared as one failing rep among several.

Two remedies are available: write into the tool description what the tool does not cover, or fold or merge the second subagent next. Either is its own variant. For description work, `/claude-api hillclimb` can iterate against the eval.

The check-in closes with one question: "Keep it and go on to <next item>? keep and go on / keep and stop / fix / revert". If the person answers fix, the change is made and rerun as the next variant. The person's decision and the numbers are recorded when the item is ticked in `PLAN.md`.